ZDR, or zero data retention, comes with a check that a platform on Claude Platform performs before giving it to an end customer. The customer having applied for ZDR doesn't satisfy that check. The platform looks at the end customer's data retention exemption and confirms that it is `active`; only after that confirmation does it give the customer zero data retention.